**Where do I put the checks for a custom tool?**

*My agent calls a `cancel_order` tool that I defined. Which layer should validate the order before it's cancelled?*

Your own code should. A custom tool in Claude Managed Agents (beta) runs in your application, not in the sandbox and not on Anthropic's servers, so your code is what limits it. The Managed Agents security settings do not secure custom tools for you.

The tool's permission policy can serve as a second limit, on one condition: your code has to act on each call's outcome. If your `cancel_order` handler ignores that outcome and runs anyway, the policy is not limiting the tool.